**"Strict" mode in Claude tool use**

"Strict" mode is an option of tool use, the Claude API feature through which a response can carry instructions and parameters for calling your tools. Tools are defined with JSON schemas, and strict mode makes the model's JSON output follow the JSON schema that you provide in the input parameters. It is relevant to Anthropic Java SDK applications whose code reads a tool's JSON parameters and relies on the declared structure.